Support agents often keep one eye on an escalations channel so they don't miss the urgent report among the routine ones. That watching can be handed off: every incoming message gets assessed and routed on arrival, and a human is @-mentioned only if the escalation rates as a P1. The Anthropic product that does this is Claude Tag. It needs a connected ticketing tool, proactive replies enabled in the channel, and a standing responsibility to triage, including the instruction that only a P1 should mention a person.